**Restarting a paused routine before the owner returns**

A teammate covering for you may need the Friday digest running again even though you paused your channel's scheduled posts for the week. They don't have to wait for your return, provided they are in that Slack channel. In Claude Tag, which puts Claude in Slack, every channel member is able to list, edit, or disable the channel's standing work (its routines, or scheduled posts), and so a paused routine can be switched on ahead of time.